The renewal-tracker skill, from the commercial-legal plugin in Anthropic's claude-for-legal repository, tells Claude to check each contract's own day-counting rule when computing a cancel-by date. Claude looks for "business day," "received by," "deemed received," "5:00 p.m. [local time]," or a notice-method clause. If the contract defines "business day" or specifies receipt mechanics, that definition controls, and any mismatch with the skill's default roll-back to the prior business day is flagged.